**How the SDK handles the `SYSTEM_PROMPT_DYNAMIC_BOUNDARY` element**

`SYSTEM_PROMPT_DYNAMIC_BOUNDARY` separates the static and per-request parts of an array-form `systemPrompt` in the TypeScript Claude Agent SDK. During assembly the SDK removes the marker, so its text never reaches Claude. The strings on each side are joined with a blank line between them.

```typescript
systemPrompt: [role, instructions, SYSTEM_PROMPT_DYNAMIC_BOUNDARY, ticketContext]
```

With these string variables, the first block is `role`, a blank line, then `instructions`. The second block is `ticketContext`.